Removing an external key config from a shell against the Claude API takes two values: the key's ID in `$EXTERNAL_KEY_ID` and an API key in `$ANTHROPIC_API_KEY`, which is passed as a Bearer token.

```bash
curl https://api.anthropic.com/v1/organizations/external_keys/$EXTERNAL_KEY_ID \
    -X DELETE \
    -H 'anthropic-version: 2026-10-21' \
    -H "Authorization: Bearer $ANTHROPIC_API_KEY"
```

This curl command invokes the Delete External Key endpoint, which refuses the deletion while any workspace references the config.